Getting a Claude reply as a sequence of events in TypeScript involves two steps: start the request, then iterate over what it returns. Iteration uses `for await (const event of stream)`, and the request names a model, a token limit in `max_tokens`, and the conversation in `messages`. The Claude API TypeScript SDK call that starts such a request is `client.messages.stream()`.

```typescript
import Anthropic from "@anthropic-ai/sdk";

const client = new Anthropic();
const stream = client.messages.stream({
  model: "claude-opus-5-6",
  max_tokens: 64000,
  messages: [{ role: "user", content: "Write a short poem about trains" }],
});

let count = 0;
for await (const event of stream) {
  count++;
}
console.log(`Received ${count} events`);
```